**Q: I'm new to CAIS. If a question gives CAISey the household's exact name, it just returns the numbers, doesn't it?**

Not always, according to Anthropic's Claude for Financial Advisors plugin. Its file `ask-caisey.md`, which sets the rules for asking CAISey (CAIS's assistant) about a client's alternative investments, says CAISey may answer a question about a household with no figures at all. It lists the households whose names match and asks which one is meant. The file adds that CAISey has done this even when the question named the household exactly as CAIS records it. The plugin's rules include a procedure for this case, starting with Claude finding the household it was handed among those CAISey listed.